**Q: If I send commands to the same `mcpdo` connection from several terminals, do they run in parallel? One of mine got refused outright.**

They don't run in parallel. A connection in `mcpdo`, the experimental MCP Inspector client, runs one call at a time, and commands from other shells queue behind the call in flight.

A refusal happens when a call is parked on an elicitation, a question that is waiting for an answer. New calls on that connection are then refused instead of queued until the elicitation is answered, so check whether one is pending. The limit is per connection: a long call to one server doesn't block your other connections.